The `.pkg` installer of Claude Desktop 7.37095.0 or later stops the macOS administrator-credentials prompt for updates on a Mac that one person uses. That prompt reads **An update is ready to install. Claude is trying to add a new helper tool.** and can appear to users who are not administrators. Deploy the `.pkg` by following the procedure for updating Claude Desktop on Macs with standard user accounts. Updates then install without the message once the user has signed in to Claude for Government. Should the message return, deploy the `.pkg` again in the same way.